**Does `access_denied` mean the user clicked decline?**

*When the Sign in with Claude callback has `error=access_denied`, I want to show "You cancelled the sign-in." Any problem with that wording?*

It can be untrue. A declined request does produce `access_denied`, but your app receives the same error when the user can't approve the request. Someone in that position would be told they cancelled something they never refused.

Whenever the callback from `auth.claude.com` includes an `error` parameter, stop the flow and tell the user that the sign-in didn't complete, without naming a cause. Make this check after `state` and `iss` have passed. In Python, where `params` holds the callback's query parameters:

```python
if "error" in params:  # for example access_denied
    raise PermissionError(params["error"])
```

Signing in with Claude is a Beta Service, and its behavior can change during the beta.